The head of a three-person agency sorts open deals by how long they have gone untouched, so her team can chase the neglected ones. The list looks short. Several deals that nobody has ever contacted are not on it at all.

Anthropic's Small Business plugin for Claude covers this in its "Absent is not zero" file under the phrase "Empty is not fresh." A record with no activity date has never been touched, which the file calls the worst case rather than the healthiest. Date comparisons silently exclude empty fields, so the records in most trouble drop out of the very list built to find them.

The file gives the plugin's skills a two-part fix: rank an absent date above the oldest date, and name it differently, so a never-touched deal is not described the same way as a merely old one.